A project manager at a large manufacturer is drawing up the schedule for the company's first AI agent. He has put nearly all of the buffer time against building the agent itself, on the assumption that this is the hard part. A colleague asks whether the delays might come from somewhere else.

Anthropic's piece "Don't let infrastructure slow down your agent build" supports the colleague's doubt. According to Anthropic, enterprise agent projects are rarely delayed because the agent is too hard to build. More often, they are blocked on data, access, and infrastructure. The claim is about frequency: a difficult build is the rare cause of delay, and these three blockers are the more common ones. If the project manager follows Anthropic's account, his schedule should look closely at data, access, and infrastructure as the likelier places for the work to stall.